**Q: What should an authorization server used with MCP do when it isn't sure it trusts the place it's about to send the user?**

It should avoid redirecting automatically. The Model Context Protocol (MCP) authorization specification, version 2026-07-28, sets three levels of obligation for authorization servers here. They MUST take precautions to prevent redirecting user agents to untrusted URIs, following the suggestions in OAuth 2.1 Section 7.12.2. They SHOULD redirect the user agent automatically only when they trust the redirection URI. When the URI is not trusted, the server MAY inform the user and rely on the user to make the correct decision, which is an option and not a requirement. These rules address open redirection, where malicious redirect URIs lead users to phishing sites.